**Report codes: handling values you do not recognize**

Report codes label the findings returned by the marketplace validation endpoints (`validate_repository` and `validate_archive`) of the Plugins API for Claude Enterprise organizations. New codes might be added, so an unfamiliar one should be read by its position in the report:

* In `manifest_error_code`, it means the content could not be validated.
* On a `plugin_errors` entry, it means a synchronization would skip the plugin.
* On a warning, it means validation found no reason to skip the plugin.